Inference hooks give your organization's AI security server a chance to refuse a prompt before Claude runs inference on it. Every governed prompt is sent to that server first, and the server can deny it in real time. Anthropic's Compliance API, the `/v1/compliance/*` endpoints that security, legal, and compliance teams use for auditing, cannot play this role, because it retrieves records only after the activity has happened. Choose inference hooks whenever the goal is to block a prompt rather than review it later.